Claude Code's security approach, as Anthropic described it on October 8, 2025 in "Beyond permission prompts: making Claude Code more secure and autonomous", was a permission-based model. By default Claude Code was read-only, meaning that it asked for permission before making modifications or running any commands. There were some exceptions: static analysis was used to auto-allow safe commands such as `echo` or `cat`. Most operations still needed explicit approval from the user.